**Q: My reading is that Zoom's `chat_channel:write:admin` has everything in `chat_channel:write` plus extras. Can you confirm?**

Confirmed, going by the classic OAuth scopes reference in the Zoom plugin of Anthropic's knowledge-work-plugins repository. `chat_channel:write:admin` ("View and manage all users' team chat channels") covers the same channel management APIs as `chat_channel:write` and adds seven more. Two handle retention: Get retention policy of a channel and Update retention policy of a channel. Three are group APIs: Invite channel members (Groups), List channel members (Groups) and Remove a member (group). The final two are List account's public channels and List the members of a mention group.